**Persisting Claude Agent SDK sessions externally**

An application that wants its agent sessions persisted externally configures this in the options it passes when a Claude Agent SDK session starts. One option is dedicated to external persistence. Within Python's `ClaudeAgentOptions` the field is written `session_store`, and within the TypeScript `Options` object the same field appears in camelCase as `sessionStore`.